**Never done workload identity federation. What do I create first?**

*I'd like GitHub Actions jobs to authenticate to Claude Platform, and I use the Python SDK.*

Begin with two Admin API objects that a federation rule will later reference. A service account is the identity being granted access, and an issuer describes who signs the incoming tokens, GitHub Actions in your case:

```python
sa = client.beta.organization.service_accounts.create(
    name="inference-worker", organization_role="developer"
)
issuer = client.beta.organization.federation.issuers.create(
    name="github-actions",
    issuer_url="https://token.actions.githubusercontent.com",
    jwks={"type": "discovery"},
)
```

Neither call accepts an API key, even an `sk-ant-admin` one. Put an `org:admin` OAuth token in `ANTHROPIC_AUTH_TOKEN`. Also leave `ANTHROPIC_API_KEY` unset, because the SDK uses the API key when both variables are present.